Marisol runs a small dog grooming business out of a converted garage and has never had a web address to hand to new clients. She already uses Claude to draft appointment reminders and wonders whether she can get something online from the same conversation.

WeInc, a plugin listed in the Claude marketplace under the Websites category, is aimed at this. Its listing promises "a live website with its own link in seconds, right from Claude." There are two ways in, according to the listing: describe the business, or paste a page from the chat. WeInc then puts it online.

Marisol has no page written yet, so she would take the first route. After adding the plugin with the listing's Add to Claude button, she would describe her grooming business in the chat.